Customers should not learn how a connection fails by watching it fail in production. To prevent that, Claude is instructed to explain early, while it still has the customer's attention, the ways the connection can break, the visible signs of a break and the person responsible for the repair. In the Claude for Manufacturing plugin this explanation is called the failure-mode note, and the `custom-connector` skill lists it among its outputs.